A museum network licensing an exhibit-guide chatbot already manages its own cloud storage and wants the retained Claude conversations kept there, under its own encryption key. The vendor's developer considers a nightly job that copies files over from the vendor's bucket.

Enterprise Frontier Safeguards (EFS, in beta) on Claude Models on Google Cloud (Google managed) has a supported route for an end customer who holds the key and bucket. The vendor first asks its Anthropic account team for the full steps. It then sets the key and bucket on the museum network's user profile, the record that identifies that end customer, using the data controls API, which is also in beta.

One consequence needs planning: Safety Cases, which appear when automated review finds possible misuse, go to the museum network's bucket. Setting the values returns a 400 error until project ownership is proven and Anthropic approves the end customer.